A company with more than one Anthropic organization should decide which will hold its end customers' user profiles before it connects an AWS account, since it can't remove that connection on its own. With the choice made, it signs in as that organization, links the account, submits its application to be an Enterprise Frontier Safeguards (EFS) platform on Amazon Bedrock, and accepts the EFS terms for customer use. All of this happens in the Verification Portal.